Write-only arguments account for the two exceptions to what the Anthropic Terraform provider (beta) stores for Managed Agents resources. Vault credential secrets are one exception, and a deployment's GitHub repository token is the other. Terraform sends both to the API and keeps them out of state. Agent system prompts, custom tool schemas and memory content get no such treatment: state holds them in plain text.